The clinical monitoring plan (CMP), as described in the NIH/FDA clinical trial protocol template of the clinical-trial-protocol skill in Anthropic's healthcare repository, is ordinarily meant to be driven by risk. The template says a CMP "ordinarily should focus on preventing or mitigating important and likely risks, identified by a risk assessment, to critical data and processes." A CMP is the separate document that details how a trial's monitoring will be carried out.